Mei teaches music lessons over Zoom and writes her own small tools. Her app shows a live web page inside a custom meeting layout, and she now wonders whether the same kind of page could sit on top of just her own video instead.

It can. The partner-built Zoom plugin for Claude lists `drawWebView` as available in both modes of the Zoom Apps Layers API: immersive mode, which controls the whole meeting view, and camera mode, which overlays the user's own camera feed. In camera mode the webview renders the app's home URL off-screen. To cover the bottom third of her frame, Mei can use the plugin's example, where `rtWidth` and `rtHeight` hold the virtual camera frame size:

```javascript
await zoomSdk.drawWebView({
  x: 0, y: rtHeight * 0.67,
  width: rtWidth, height: rtHeight * 0.33,
  zIndex: 2
});
```

Calling `await zoomSdk.clearWebView();` hides the webview while the app keeps running.